Activation comes before attachment: your Amazon S3 bucket is ready to attach for Enterprise Frontier Safeguards (beta) once Anthropic's checks pass and its status is `available`. The attach request's `external_storage_id`, a value such as `estrg_01SDCCSbTxrXDpWc1phhtcfK`, must also identify an External Storage record (Anthropic's entry for your bucket) within your own organization. Miss either condition and the Claude Admin API fails with `storage_not_attachable`. Fix whichever is wrong and send the request again; a `message` citing some other cause is a matter for your Anthropic account team.